`anthropic_beta_bedrock_agent`, `anthropic_beta_bedrock_memory_store` and `anthropic_beta_bedrock_memory` are the Anthropic Terraform provider's resource types for Claude Managed Agents on Amazon Bedrock. They manage an agent, a memory store and a memory on that platform, and they are separate from types such as `anthropic_beta_agent`. A provider block that sets `platform = "bedrock"` uses only the Amazon Bedrock types. The provider is in beta.